# Pairing Session: Shrinking a Long History Without Invalidating Thinking

Devi and Tom were reducing the context of a coding agent on Claude Sonnet 5.6, a model with preserved thinking. On the Claude API it runs the prefix check, which validates each returned thinking block against the content before it.

Tom proposed deleting old tool results in code. Devi said that would count as a change: removing, editing, inserting, or moving any earlier message does, whatever its role. Even one word of a tool description counts, as does text ahead of a thinking block in the same message.

"Then I'll strip every second thinking block," Tom said. Devi drew blocks 1 to 5. Apart from the first one sent, each block must follow the same thinking block it followed when Claude produced it. Cutting the oldest, the newest, or all five keeps that intact. Cutting block 3 alone breaks the run and fails.

She suggested context editing or compaction at a token threshold. Both affect only what Claude reads, so the check never treats them as changes. Tom asked about on-demand compaction, and she warned that it isn't covered by that rule and has its own conditions for kept thinking.

Tom wanted to know what gets compared once a threshold compaction block exists. Devi listed `system`, `tools`, and the messages from that block on. Their agent uses async tools, so the API would also compare each call still running at the block, plus its last result before it.

They settled on append-only code: assistant turns returned exactly, `system` and `tools` built once, updates added at the end. Such code doesn't cause failures, and it gives one result on every request. Setting `prefix_mismatch_behavior` is the other way to get that.